A backend engineer writing a fleet-tracking service in Go prefers to build his tools from source. He installs `ant`, the command-line tool for the Claude API, this way, and afterwards his shell can't find the command.

The source install uses `go install`, and it needs Go 1.26.11 or later:

```bash
go install github.com/anthropics/anthropic-cli/v2/cmd/ant@latest
```

If the install finished, the missing command points to `PATH`, the list of directories that the shell searches for programs. `go install` puts the `ant` binary in `$(go env GOPATH)/bin`, and that directory has to be on the list. He adds it:

```bash
export PATH="$PATH:$(go env GOPATH)/bin"
```

Anyone whose `PATH` already includes that directory can skip the export. With the binary reachable, he can run `ant auth login` to sign in.